`"type": "cloud"`, placed in the `config` of a Claude Managed Agents (beta) environment, selects a cloud sandbox. Two sibling fields customize it: `packages` for what gets installed and `networking` for outbound access. A Python example with both:

```python
environment = client.beta.environments.create(
    name="data-analysis",
    config={
        "type": "cloud",
        "packages": {"pip": ["pandas"]},
        "networking": {"type": "limited", "allow_package_managers": True},
    },
)
```

Sandboxes on your own infrastructure are a different option, called self-hosted sandboxes.